Overnight, a crossword publisher's agent fills grids by calling a word-list tool. One morning the log shows a stubborn grid on which the agent kept making lookups far longer than intended. On another grid, a long turn was cut off partway through.

The agent uses the Claude SDK tool runner (beta), which repeats the cycle of API call, tool execution and result delivery until Claude stops calling tools. The two symptoms have separate fixes, both available without leaving the runner.

For the runaway session, `max_iterations` bounds the whole loop. For the cut-off turn, the runner allows per-turn retries and parameter changes: the developer raises `max_tokens` and re-runs the truncated turn. One special case affects Ruby: turns sent through a take-over with `runner.feed_messages` aren't counted by `max_iterations`, so code that uses it must count those turns itself.